# Troubleshooting Claude Code cloud sessions: git hosts, setup scripts, and timeouts

These entries cover cloud sessions, which are Claude Code sessions running on cloud infrastructure. They are available on Pro, Max, Ultra, and Team plans, and for Enterprise seats that include Claude Code.

## My GitLab or Bitbucket repository won't clone

Anthropic-hosted environments clone only from GitHub. To get a GitLab, Bitbucket, or other non-GitHub repository into a cloud session, send it as a local bundle by setting `CCR_FORCE_BUNDLE=1` before starting the session from your terminal:

```bash
export CCR_FORCE_BUNDLE=1
claude --cloud
```

## The bundled session can't push its work

That behavior is expected. A session that received a non-GitHub repository as a bundle cannot push results to that repository's remote.

## Claude can't open a pull request

Check where the repository is hosted. Cloud sessions create pull requests only on GitHub, so a repository that lives on another host doesn't qualify.

## My setup script isn't being cached

A setup script belongs to the cloud environment, the saved configuration that a cloud session runs in. Caching happens only when the script finishes in roughly five minutes. Time the script, and shorten it if it runs past that point.

## A long command or a startup hook gets cut off

Commands that Claude runs in a cloud session are subject to a default timeout. The same is true of SessionStart hooks, one type of the hook scripts that run at session lifecycle events. Neither default is fixed, so you can change the timeout when a build, a test suite, or a hook needs more time.